# Code review: labeling connector decisions from the Activity Feed (Python)

The function under review labels `admin_connector_request_resolved` activities from the Compliance API's Activity Feed for a Claude Enterprise organization. Its arguments are field values taken from the activity, plus a local dictionary keyed by each connector's `id`.

```python
def label(decision, resolved_count, mcp_server_id, connectors_by_id):
    connector = connectors_by_id[mcp_server_id]
    if decision == "approved":
        return f"request approved: {connector}"
    if decision == "denied":
        return f"request denied: {connector}"
```

**Comment 1: wrong value.** The `decision` for a denial, whether by a key or an owner, is `dismissed`. A key's approval is `approved`. The `"denied"` branch never matches.

**Comment 2: blocks are mislabeled.** A block stops a connector from being requested, and this activity has no indication that one was set or removed. Setting a block is logged as `dismissed`. Removing a block on its own is logged as `approved` with `resolved_count` of `0`. Since `resolved_count` counts the waiting members a decision answered, use it.

**Comment 3: bad lookup.** `mcp_server_id` identifies the directory connector the request concerned. It is not a connector's `id`, and decisions made in claude.ai can carry an older identifier.

```python
def label(decision, resolved_count, mcp_server_id):
    if decision == "approved" and resolved_count == 0:
        text = "approved, nobody answered (possible block removal)"
    elif decision == "approved":
        text = f"approved for {resolved_count} waiting members"
    else:
        text = "dismissed (denial or block set)"
    return f"{text}: directory connector {mcp_server_id}"
```

**Comment 4: read blocks from the API that lists them.** `GET /v1/organizations/connector_request_blocks` returns the connectors the organization has blocked from requests, and appending `/{directory_connector_id}` retrieves one. These endpoints belong to the Admin API's Connectors API, which is in beta, needs the `anthropic-beta: ce-connectors-2026-09-16` header, and is unavailable to organizations with HIPAA readiness enabled.